# Worked example: calling Claude Haiku 4.5 on Amazon Bedrock from a terminal

A developer wants to send a test message to Claude Haiku 4.5 through Amazon Bedrock's `bedrock-runtime` endpoint. The inference profile ID, meaning a routing prefix plus the base model ID, is `global.anthropic.claude-haiku-4-5-20251001-v1:0`. Two properties of this model affect the request.

First, the ID contains a colon. With cURL the ID is part of the URL path, and that path gets signed with AWS SigV4. cURL 8.9.0 or later signs such a path correctly, so the developer confirms that version before continuing.

Second, the model is numbered below 4.6. On Bedrock, Claude models numbered 4.6 or lower don't support API version `2026-10-21`. With cURL the developer writes `anthropic_version` directly into the body, next to `max_tokens` and `messages`:

```bash
eval "$(aws configure export-credentials --format env)"

curl https://bedrock-runtime.us-west-2.amazonaws.com/model/global.anthropic.claude-haiku-4-5-20251001-v1:0/invoke \
  --aws-sigv4 "aws:amz:us-west-2:bedrock" \
  -u "$AWS_ACCESS_KEY_ID:$AWS_SECRET_ACCESS_KEY" \
  -H "x-amz-security-token: $AWS_SESSION_TOKEN" \
  -H "content-type: application/json" \
  -d '{
    "anthropic_version": "bedrock-2023-05-31",
    "max_tokens": 1024,
    "messages": [{"role": "user", "content": "Hello, world"}]
  }'
```

The `eval` line turns the AWS CLI configuration into the three environment variables that the command reads. The access key and secret go to `-u`, and the session token goes into the `x-amz-security-token` header.

Had the developer used Anthropic's `ant` CLI, its default would have been a problem, because it sends `2026-10-21` unless told otherwise. For Claude Haiku 4.5, `ant` needs a request body supplied on stdin with `anthropic_version` set to `bedrock-2023-05-31`.